**Q: Experienced MCP client author here. My code blocks on `tasks/result` and shows running jobs using `tasks/list`. What do I change for 2026-07-28?**

Both calls have to go. Model Context Protocol (MCP) specification revision 2026-07-28 redesigned tasks as the official extension `io.modelcontextprotocol/tasks` (SEP-2663), and the methods changed like this:

- The blocking `tasks/result` method was replaced by polling with `tasks/get`.
- `tasks/update` was added for sending input from the client to the server.
- `tasks/list` was removed.

Rewrite the blocking wait as a loop that polls `tasks/get`, and stop relying on `tasks/list` for your job view. Because tasks now live outside the core protocol, your client also declares the extension in the request's capabilities, and the server decides when to return a task handle.